# Questions and answers: writing, finding and reading content in Claude Code 2.1.327

These answers describe improvements released in Claude Code 2.1.327 on November 17, 2026.

**I use a model that Claude Code doesn't recognize. What happens when a long reply is cut off?**
The release improved this case. A reply on an unrecognized model that was cut at 32,000 output tokens continued with a limit of 128,000. The change was reported for unrecognized models specifically.

**Can I search the transcript for a line that Claude put into a file?**
Yes. The transcript is the record of the session, and 2.1.327 extended its search to find text inside edits and written files.

**How does the Artifact tool read a file that was uploaded?**
Since this release the Artifact tool accepts the address that the artifact's page shows for an uploaded file. Other forms still fail. Most of those failures return a message that says to read uploads one per call, by id.

**Will Claude commit a file that holds secrets?**
On newer models and in PowerShell, 2.1.327 improved commits by telling Claude not to commit files that likely contain secrets. What the release added is that instruction to Claude.

**How do I know that I have these improvements?**
Run `claude --version` and look for 2.1.327 or later.